Sofia is writing a parser for a report on connectors that her engineering firm's staff cannot request, and she needs to know which fields to read.

The Claude API's Get Connector Request Block endpoint, called with `anthropic-beta: ce-connectors-2026-09-16`, returns the object that stops members from asking for one directory connector. An example 200 response with placeholder values looks like this:

```json
{
  "created_at": "2019-12-27T18:11:19.117Z",
  "directory_connector": {
    "id": "id",
    "description": "description",
    "directory_url": "directory_url",
    "name": "name",
    "type": "directory_connector",
    "url": "url"
  },
  "type": "connector_request_block"
}
```

The top level holds the `created_at` timestamp, a `type` of `"connector_request_block"` and the nested `directory_connector` object. The block has no ID of its own, so Sofia identifies it by `directory_connector.id`. The Connectors API is a Claude Enterprise-only beta, unavailable to Claude Platform (Claude Console) organizations and organizations with HIPAA readiness enabled.